Three different causes can lie behind navigation that breaks at some widths: the menu has too many items, its items are too wide, or its containers don't flex properly. Which one applies determines the right repair. The options include reworking the hierarchy so that it needs less horizontal space, changing padding and font sizes so that items stop wrapping, and collapsing to a hamburger menu at a breakpoint. Anthropic's October 10, 2025 article "Build responsive web layouts" presents these as suggestions Claude can make after analyzing the navigation structure.